A card number or password can still turn up on your Android home screen if it's part of text pulled from a connected app. This is possible even though Claude has instructions to keep passwords, bank numbers, card numbers, and government ID numbers out of the widgets it builds. Keep that exception in mind when using a connector with Claude-made home screen widgets, the Claude for Android beta for Pro, Max, and Ultra plans.